The permit system behind a town's parking app sometimes hangs for minutes. A developer whose agent issues resident permits through it worries that giving up on one slow request will wreck the agent's parallel work on renewal reminders.

That work is unaffected. In Claude Managed Agents sessions with async tools (beta, header `managed-agents-2026-04-01`), the client sets its own time limit for each call that its code answers. At the limit, it stops the work and sends a `user.custom_tool_result` event with `is_error` set to `true`. The error goes to the script that made the call, while the agent's other scripts carry on. One hazard remains: the agent might call the tool again after the call has ended. The permit tool has to be safe to repeat, for instance by checking whether the resident already holds a permit before issuing one.